A consultant bookmarked the settings page where she connected a Google Cloud KMS key for a dental-supply wholesaler's staff chat. Her next job is a chess-coaching app built on the Claude API, and the bookmark leads to the wrong product.

Customer-managed encryption keys (CMEK) have a separate entry point in each one:

* **Claude Enterprise (the wholesaler):** in claude.ai, open **Organization settings**, go to the Data and privacy page (`https://claude.ai/admin-settings/data-privacy-controls`) and find **Encryption keys**. This takes an Owner or Primary Owner.
* **Claude Platform (the chess app):** in the Claude Console, open the Data retention page (`https://platform.claude.com/data-controls/retention#encryption-keys`) and find **Encryption keys**. This takes an Organization Admin.

If the Data retention page shows no such section, choose **Organization** in the dropdown menu at the top.